After an SDK upgrade, the recipe chatbot on a PHP cooking site crashes on its first request, although static analysis passed with no complaint. The failing line passes the question text first and the speaker second:

```php
MessageParam::with('Hello, Claude', 'user');
```

In the Claude API PHP SDK for API version `2026-10-21`, `role` is the first parameter of `MessageParam::with()`. Positional arguments in the old order, content and then role, make PHP throw `UnhandledMatchError`, and PHPStan does not warn about it. The same mistake shows up as a `TypeError` when `content` is a list or `role` is an enum case.

Because a clean PHPStan run won't reveal the `UnhandledMatchError` case, the developer should search for positional `with()` calls. Each is fixed by swapping the two arguments or by using the role's own class:

```php
UserMessageParam::with('Hello, Claude');
```